`always_ask` and `auto` are the two `permission_policy` types in Claude Managed Agents that can end in a request for client approval. A tool with `permission_policy: { type: 'always_ask' }` produces tool-use events with `evaluated_permission === 'ask'`. A tool with `{ type: 'auto' }` produces the same value when the server reaches no determination. Because the event reports the outcome in both cases, confirmation code should read the event and ignore which policy was configured:

```ts
if (event.evaluated_permission === 'ask') {
  // answer with user.tool_confirmation
}
```

This TypeScript test applies to `agent.tool_use`, `agent.mcp_tool_use` and `agent.custom_tool_use` events.